**Q: I figured MCP servers are normally local stdio processes. Why did `build-mcp-server` suggest a remote server for my wrapper around a cloud API?**

For anything that wraps a cloud API, remote Streamable HTTP is the default deployment path of the `build-mcp-server` skill in the `mcp-server-dev` plugin. There are three reasons. A remote Model Context Protocol (MCP) server has zero install friction. One deployment serves all of your users. OAuth flows also work properly, because the server can handle redirects and token storage. Local stdio is still an option in the skill, but it is positioned for prototyping.